A junior associate at a boutique bank keeps finding broken ratios in a half-built peer spreadsheet because she types numbers and formulas at the same time. The comps-analysis skill in the market-researcher plugin of Anthropic's anthropics/financial-services repository, which teaches Claude to build comparable company analyses, sets a different order. Claude enters all raw data first, as blue text, and completes those inputs before writing any formula. It then builds formulas row by row, testing each calculation before starting the next. The color convention separates the two kinds of cell: blue marks inputs and black marks formulas. For the associate, that means finishing the revenue and market cap figures in blue, then adding and checking the black calculations one row at a time.